Maria runs the help desk at an online retailer. Her team answers the same questions all day, and the finance director sees the department only as a line of expenses. She wants to know whether any vendor has automated most of that work and also made support useful to the rest of the business.

Kodif is a customer support automation platform founded by a former Uber engineering leader. It uses Claude, accessed through Amazon Bedrock on AWS, to power AI agents. According to Anthropic's Kodif case study, those agents automate up to 90% of support tickets. The 90% is an upper figure, and other clients reached 65-75%.

Kodif's aim also addresses the finance director's view. It wants to turn support departments, traditionally cost centers, into sources of revenue and of business intelligence, meaning insight drawn from what customers write in their tickets.